Suppose developers update a plugin marketplace repository often, and the Owner of their Claude Team or Enterprise organization doesn't want to select **Re-sync** after every change. Pushes to the repository's default branch can start the sync instead, provided the repository has a webhook, which this behavior requires. The setting that enables it is in the **Sync** section of the marketplace's page in **Organization settings**, and it's called **Sync automatically**.